# Parallel for Claude: Open Features Compared with Conditional Ones

Parallel, a plugin in the Claude marketplace (claude.com/marketplace/plugins/parallel), provides web search, web research and web scraping for public pages. Its features come with different conditions attached.

| Feature | Condition or limit |
|---|---|
| Searching the web and reading pages | No account is needed |
| Flight search | Eligible users only |
| Shopping, for price comparison | Eligible users only |
| Data enrichment, FindAll and web monitoring | Added by the CLI skills |
| `parallel-deep-research` skill | Used only on an explicit request |
| `parallel-subagent` | Cannot read files |

The first row is the most open: Parallel's listing says search and page reading work without an account. Flights and Shopping are narrower, since the listing offers them to eligible users.

Data enrichment, FindAll and web monitoring arrive through the plugin's CLI skills, and the listing presents them as tools for company research and market research.

The last two rows concern how individual components operate. The `parallel-deep-research` skill is to be used only when the user explicitly says 'deep research', 'exhaustive', 'comprehensive report' or 'thorough investigation', and it is slower and more expensive than `parallel-web-search`. The limit on `parallel-subagent` is one of capability: it executes `parallel-cli` commands and hands back what they output, but it has no ability to read files.